**Microsoft Foundry as the model provider for Claude Code GitHub Actions**

The Claude Code GitHub Action can send inference to a Microsoft Foundry resource rather than the Claude API. A Foundry workflow has three parts: a trigger, an Azure sign-in, and the Claude step.

The example trigger listens for three GitHub events: `issue_comment` (created), `pull_request_review_comment` (created), and `issues` (opened). A job-level `if` lets the job proceed only when `@claude` appears in the comment body, or in the body or title of a new issue. On a public repository, a comment with that phrase starts the workflow whoever writes it.

Signing in takes three repository secrets. `AZURE_CLIENT_ID` is the client ID of the Microsoft Entra application, `AZURE_TENANT_ID` is the Microsoft Entra tenant ID, and `AZURE_SUBSCRIPTION_ID` is the Azure subscription ID.

```yaml
- name: Authenticate to Azure
  uses: azure/login@v2
  with:
    client-id: ${{ secrets.AZURE_CLIENT_ID }}
    tenant-id: ${{ secrets.AZURE_TENANT_ID }}
    subscription-id: ${{ secrets.AZURE_SUBSCRIPTION_ID }}

- uses: anthropics/claude-code-action@v1
  with:
    github_token: ${{ steps.app-token.outputs.token }}
    use_foundry: "true"
    claude_args: '--model claude-sonnet-5'
  env:
    ANTHROPIC_FOUNDRY_RESOURCE: your-resource-name
```

The `azure/login` step authenticates with the workflow's OpenID Connect (OIDC) token. No output of that step is passed to the Claude step, because Claude Code finds the credentials through the Azure default credential chain. The `github_token` value comes from an earlier `app-token` step that generates a custom GitHub App token.

Two values depend on your Foundry setup. `ANTHROPIC_FOUNDRY_RESOURCE` takes the resource name in place of `your-resource-name`, and Claude Code builds the endpoint URL from it. The ID after `--model` has to match a Claude deployment in that same resource.